**`/code-review` at medium effort**

`/code-review` widened its output at medium effort in Claude Code 2.1.290, released October 5, 2026. It began to also report cleanup findings and findings about CLAUDE.md conventions. The change applied on models that have no tuned review settings, a group that included Opus 5.5 and Sonnet 5.5.